**Starting a fresh project. Which dated web search tool type goes in my Claude request?**

Pick by the capability you need, since each of the three versions builds on the one before:

| Tool type | What you get |
|---|---|
| `web_search_20250305` | Basic web search |
| `web_search_20260209` | The first version with dynamic filtering, where Claude runs code to discard irrelevant results before they reach the context window |
| `web_search_20260318` | Dynamic filtering plus response inclusion control for agentic workflows |

One caveat applies from `web_search_20260209` onward: because those versions use dynamic filtering, they are by default not eligible for Legacy ZDR (Zero Data Retention), EFS ZDR or HIPAA readiness. Setting `"allowed_callers": ["direct"]` on the tool turns the filtering off. Filtering also needs a Claude 4.6 or later model, or Claude Mythos Preview.